**How do I permanently remove a Code Artifact through the Claude Compliance API, and can I restore it if I change my mind?**

Use the Delete Code Artifact endpoint of the Claude Compliance API: `DELETE /v1/compliance/apps/code/artifacts/{artifact_id}`, where `{artifact_id}` is the Artifact's tagged ID, such as `cart_abc123`. The call permanently deletes the Code Artifact together with all of its versions, so the scope is the whole Artifact and no earlier version survives.

You can't restore it. The operation is destructive and cannot be undone, so confirm that you have the right ID before sending the request.